**I assumed the Intuit TurboTax plugin for Claude is mainly about federal taxes. Have I got that right?**

That matches how the plugin is described. Its listing in the Claude marketplace says users can "Get fast federal tax estimates and discover filing options with Intuit TurboTax-powered tools." Federal is the only level of tax that the description names for its estimates. The same sentence gives the plugin a second purpose, which is helping people find out what filing options they have. According to the listing, both the estimates and the filing-option discovery come from tools powered by Intuit TurboTax, and the word "fast" is the listing's own characterization of the estimates.